**Q: I'm new to this. Once tax-prep works out my estimate, it submits it for me and I can skip the accountant, correct?**

No, on both counts. The tax-prep skill, part of Anthropic's small-business plugin, gives Claude the instruction "Do not file anything, ever." It also tells Claude not to give tax advice. Every output is preparation material for a CPA (certified public accountant) and says so in its header, which reads "Prepared for review by your accountant — not tax advice." What you receive is a packet, such as an estimated-payment breakdown or a 1099-NEC candidate list, that is meant to go to your accountant for review. The skill stops at producing that packet.